The maintainers of an open-source invoicing library have their agent, its environment and its stored GitHub tool login ready. What remains is the PHP call that starts a dependency-upgrade run with the library's code in place. In Claude Managed Agents (beta), a session is that run, and `$client->beta->sessions->create` in the Anthropic PHP SDK ties the pieces together.

```php
$session = $client->beta->sessions->create(
    agent: $agent->id,
    environmentID: $environment->id,
    asyncTools: ['type' => 'enabled'],
    vaultIDs: [$vault->id],
    resources: [
        [
            'type' => 'github_repository',
            'url' => 'https://github.com/org/repo',
            'mount_path' => '/workspace/repo',
            'authorization_token' => 'ghp_your_github_token',
        ],
    ],
);
```

`agent` and `environmentID` reference objects that already exist; the agent is created once in setup and its ID reused, not created per request. `vaultIDs` attaches the vault that holds the GitHub MCP server credential, and the `github_repository` entry in `resources` mounts the repository at `mount_path`.